# Worked example: swapping tools between turns with the Claude Python SDK

A travel assistant on `claude-opus-5-6` starts with `get_weather`. Once the user is ready to book, it should lose that tool and gain `book_hotel`. Mid-conversation tool changes, a Messages API beta, handle the swap while preserving the prompt cache.

Both tools are declared up front, and the array is never modified. Declared tools are offered from the first turn unless they carry `defer_loading: true`, so `book_hotel` gets that setting and waits for a `tool_addition` block.

```python
city = {
    "type": "object",
    "properties": {"location": {"type": "string"}},
    "required": ["location"],
}
tools = [
    {"name": "get_weather", "description": "Get the current weather.",
     "input_schema": city},
    {"name": "book_hotel", "description": "Book a hotel.",
     "input_schema": city, "defer_loading": True},
]

messages.append({"role": "user", "content": "Book me a hotel in Lyon."})
messages.append({
    "role": "system",
    "content": [
        {"type": "tool_removal",
         "tool": {"type": "tool_reference", "name": "get_weather"}},
        {"type": "tool_addition",
         "tool": {"type": "tool_reference", "name": "book_hotel"}},
    ],
})

response = client.beta.messages.create(
    model="claude-opus-5-6",
    max_tokens=1024,
    betas=["inline-tools-2026-09-15"],
    tools=tools,
    messages=messages,
)
```

Here `client` is `anthropic.Anthropic()` and `messages` holds the earlier turns, which remain byte-identical, so the cache still hits. If the weather matters again, a later `tool_addition` naming `get_weather` re-offers it.

A typo such as `book_hotels` names an undeclared tool and produces a 400 error. The Claude API marks it with `error.details.error_code` equal to `tool_reference_unresolved`.

`tool_reference` fits tools declared in `tools`. For one MCP connector tool, the reference would be `mcp_tool_reference` with `server_name` and `name`, and for a whole MCP toolset it would be `mcp_toolset_reference` with `server_name`.